Which type fits each value in a Python tool loop on the Claude API? Anthropic's inventory agent gives an answer for four of them. The history of the conversation is annotated `list[MessageParam]`, and the response returned by a request is a `Message`. Results going back to Claude form a `list[ToolResultBlockParam]`, while the dictionary that defines the tool is a `ToolParam`. Requests are made through a client built with `anthropic.Anthropic()`.

```python
client = anthropic.Anthropic()

messages: list[MessageParam] = []
```